A relative path source in `marketplace.json`, such as `./plugins/deploy-tools`, points to a plugin folder inside the marketplace repository. It is the way to include private plugins in organization sync on claude.ai: place the plugin folders in the marketplace repository and reference each with a path that starts with `./`. Organization sync packages each plugin during distribution, so members never need access to a separate source repository.